Audience, objectives, channel choices and measurement are the four foundations that one skill in a Claude marketplace plugin uses for marketing slides. The listing for Presentations & Slides Design - Automations.app says this skill produces strategy and campaign presentations that are actionable. A marketer looking for it among the plugin's included skills would find it as marketing-strategy-deck.